The create call for user profiles on the Claude API, `POST /v1/user_profiles`, is not idempotent. Its response includes an ID starting with `uprof_`, and that ID belongs on your own record for the customer so you can reuse it. When the customer is a company, create a single profile for the company instead of one per person. In Python:

```python
profile = client.user_profiles.create(
    name="Example Corp",
    access_type="passthrough",
    external_user_details={"reference_id": "cust-123"},
)
# Save profile.id on the customer record for cust-123
```